A stopped sandbox in the OpenShell quickstart for Claude Managed Agents comes back when its session receives a new user message. The message goes out through `ant beta:sessions:events send`:

```sh
ant beta:sessions:events send \
  --session-id "$session" \
  --event '{type: user.message, content: [{type: text, text: "..."}]}'
```

Seeing what the agent wrote back means listing the session's events, keeping only the type `agent.message` and extracting their text as YAML. Here `$session` holds the `sesn_...` ID, and the command is `ant beta:sessions:events list --session-id "$session" --type agent.message --transform 'content.#.text' --format yaml`.